**Reading `stop_reason` on `session.status_idle` (Claude Managed Agents)**

`stop_reason` on a `session.status_idle` event decides whether a Claude Managed Agents client leaves its event loop. If the value is `requires_action`, the loop continues. Any other value means break. The only other exit condition is a `session.status_terminated` event. Put together, the rule reads: break on terminated, break on idle unless the reason is `requires_action`, and otherwise keep reading events.